**Why can't I find the MCP Connector on client.Messages.New?**

I want Claude to use tools from my MCP server through the Claude API's MCP Connector. In Go I've done everything with `client.Messages.New` so far and expected this to work the same way. Where does it live?

**Answer:** The MCP Connector is in beta, so the Anthropic Go SDK exposes it through the beta namespace. Call `client.Beta.Messages.New`, build the request as `anthropic.BetaMessageNewParams`, and include the beta constant:

```go
Betas: []anthropic.AnthropicBeta{anthropic.AnthropicBetaMCPClient2025_11_20},
```

The rest of the request uses beta types too, such as `[]anthropic.BetaToolUnionParam` for `Tools` and `[]anthropic.BetaMessageParam` for `Messages`. You'll also need your server listed in `MCPServers` and a `BetaMCPToolsetParam` in `Tools` that names it.